Hot sauce makers use a small web tool to get a launch page for each new bottle. Whether the sauce is a smoky chipotle or a bright mango habanero, Claude Opus 4.5 hands back a flat fill behind a familiar grid of cards.

Both symptoms are addressed in Anthropic's sample `<frontend_aesthetics>` system prompt. Its guidance on backgrounds reads:

```text
- Backgrounds: Create atmosphere and depth rather than defaulting to solid colors. Layer
CSS gradients, use geometric patterns, or add contextual effects that match the overall
aesthetic.
```

Its avoid list rules out predictable layouts and component patterns, along with cookie-cutter design that lacks context-specific character. The closing paragraph asks Claude to vary between light and dark themes, different fonts and different aesthetics, which matters for a tool that produces many pages. The developer adds the whole snippet to the system prompt and keeps describing each sauce in the request.